**What the wait time limit doesn't do**

The time limit of a `wait` call, the smaller of `timeout_seconds` and `max_wait_seconds`, applies to one wait only. In async tools on the Claude Messages API, it doesn't stop a tool call that never finishes, because a model such as `claude-opus-5-6` can call `wait` again after the limit passes. To give up on such a call, the application ends the call early. Long waits have a second cost: one that outlasts the prompt cache's lifetime loses the cache.